A Claude Code user who works with Zoho's full-stack serverless cloud platform can find an official plugin for it in the Claude plugin marketplace. The platform is called Catalyst by Zoho, and the marketplace entry uses that identical name, so "Catalyst by Zoho" refers both to the cloud platform and to its Claude Code plugin.